**"Model switch was blocked by a PreModelSwitch hook" in Claude Code**

A PreModelSwitch hook is a Claude Code hook that can approve or refuse a requested model switch. When one doesn't approve, the session keeps its current model and Claude Code prints a message naming the target model, with a reason after the colon:

```text
Model switch to Opus 4.6 was blocked by a PreModelSwitch hook: Opus 4.6 is retired for this project. Use a newer model.
```

If the request came from an Agent SDK host or Remote Control rather than a command you typed, the message is `Model switch blocked by a PreModelSwitch hook`, and the target model isn't named.